**Our Claude API prototype makes one fixed call to a calendar tool and prints the reply. My lead asked what separates that from something production-shaped. What should I tell her?**

Three capabilities make up the gap, going by the progression in Anthropic's "Build a tool-using agent" tutorial. The first is multiple tools: the agent offers more than one entry in `tools`, such as `list_calendar_events` alongside `create_calendar_event`, and your code dispatches on the tool name. The second is parallel calls: one response can contain several `tool_use` blocks (Claude's requests to run a tool), and each needs its own result. The third is error handling: when a tool raises, the code returns the message in a `tool_result` block with `is_error: true` instead of crashing. Your prototype resembles the tutorial's starting point, a single hardcoded tool call.